For someone learning to build custom iOS video sessions with the Zoom Video SDK, a set reading order exists. First comes `ios.md`. Two concept files follow, one on the lifecycle workflow and one on architecture, then an example of the session-join pattern and a file of high-level scenarios. Three references come next: an iOS reference map, environment variables, and versioning and compatibility. Troubleshooting of common issues is the ninth and last item. This sequence is the "Start Here" list of `zoom-video-sdk-ios`, a skill in the Zoom plugin within Anthropic's `knowledge-work-plugins` repository.